SEP-414, a Model Context Protocol (MCP) proposal created on 2025-04-25, includes a non-normative example of OpenTelemetry trace context in a request. The example is a `tools/call` request for the `get_weather` tool, and it places the `traceparent` key in `params._meta`, beside `name` and `arguments`:

```json
{
  "jsonrpc": "2.0",
  "id": 2,
  "method": "tools/call",
  "params": {
    "name": "get_weather",
    "arguments": {
      "location": "New York"
    },
    "_meta": {
      "traceparent": "00-0af7651916cd43dd8448eb211c80319c-00f067aa0ba902b7-01"
    }
  }
}
```

Being non-normative, the example illustrates the convention rather than defining requirements.